**`mcp-tunnel` and `values.yaml` in certificate renewal commands**

`mcp-tunnel` is the name that Helm commands use, along with `values.yaml`, when you renew your own server certificate on a Claude Enterprise MCP tunnel. For an install with another install name, that name replaces `mcp-tunnel` in each step and command, including those in related procedures. Installs managed with Argo CD or `kubectl apply`, including Kustomize, follow the Helm instructions wherever their tool has none of its own. These rules apply unless a step says otherwise.